**Replacing one proxy credential without opening the others**

To swap out the TLS files, the interception CA or the key without having to read the rest, each must live in its own Kubernetes Secret, three in total. Read access goes to the proxy's user, granted by a Secret's file mode or by a pod group that no other workload or container in the pod shares. The example Deployment sets `fsGroup: 10001`, matching the proxy user's own group. These are requirements for the pod of the self-hosted Agent Proxy, a public beta part of Claude Code.